For a community theater's ticketing helper, a volunteer developer hand-wrote separate tool schemas for opening a page, clicking and typing, so that Claude could check seat availability on venue websites. The Claude API already defines these actions in its browser use tool.

Browser use is a client-side tool: the application runs the browser and Claude drives it. A single entry in `tools` replaces the home-made schemas:

```json
{"type": "browser_toolset_20260801"}
```

The entry has no `name` field, and the request needs no beta header. Claude then calls member tools such as `navigate`, `read_page`, `left_click`, `type` and `screenshot`, which the application executes. The tool runs on Claude Opus 4.8 and later, Sonnet 5 and later, Haiku 5.5, and Fable and Mythos models. It isn't available in Managed Agents.